**Our API account is prepaid and the automatic top-up seems to have been switched off. Can I see that in the compliance logs?**

You can. The Claude Compliance API calls this feature auto-recharge, and two activity types from `GET /v1/compliance/activities` cover it for API prepaid organizations. `prepaid_auto_recharge_disabled` is the one you want: it records that auto-recharge was disabled. Its companion, `prepaid_auto_recharge_updated`, records that the auto-recharge settings were updated.

Request both to see the history together:

```
GET /v1/compliance/activities?activity_types[]=prepaid_auto_recharge_disabled&activity_types[]=prepaid_auto_recharge_updated
```

Each record has an `actor` field and an optional `created_at`. A page may hold fewer than `limit` activities while `has_more` is `true`, so continue paging until `has_more` is `false`.